A proof document exists at the end of the drafting step even when open questions have been sent out for answers. Posing extra queries does not postpone `DIR/proof.md`; it only means the answers come back and the judge gets one more invocation. The judge also replaces `DIR/notes.md` with a fresh version and keeps its reply below 150 words. These requirements close the DRAFT BRIEF of `/math-proof:siege`, a skill in the math-proof Claude Code plugin.